Priyanka, a platform engineering manager, has read plenty of usage charts and still leaves without a to-do list. She wants to know what to change, and she wants to pass each item to the right teammate.

The Recommendations section of a smart report serves this purpose. Smart reports, offered on Claude Enterprise plans and off until an Owner or Primary Owner enables them, analyze how a team uses Claude. Recommendations brings the report's suggestions together in one list. That list includes recurring workflows to turn into skills, examples of complex work from across the team, and rules to add to the code repository.

To get a finding to the people who can act on it, Priyanka shares it as an artifact. A suggested repository rule can go to the repository's maintainers, and a recurring workflow to whoever builds the team's shared skills.